**Q: I want to run a Zoom bot in a container on a cloud server with no desktop. I believe the Linux Meeting SDK works without a GUI. True?**

True, according to the `meeting-sdk/linux` skill in the Zoom plugin (anthropics/knowledge-work-plugins). It describes the Zoom Meeting SDK for Linux as a "C++ library optimized for headless server environments." Headless means it runs with no graphical interface, and the skill presents that as a fit for Docker and cloud deployments. It also lists the SDK as Docker-ready, with pre-configured Dockerfiles for CentOS and Ubuntu. For dependencies, Docker and CMake details, the skill refers to its `references/linux-reference.md` file.